Shipping an app update involves work beyond the build itself: a release brief, copy for the store listing and a plan for changing the screenshots. In the AppScreens plugin for Claude, those three tasks belong to the skill named `app-release-prep`, which handles releases for either the App Store or Google Play. Once AppScreens is connected, the same skill can also show a preview of the listing text and apply it.